**Before pasting text from web pages into Claude Code, I run it through a cleanup script in case it contains hidden characters I can't see. Does Claude Code do anything about those on its own?**

It does. When text you paste into the Claude Code prompt carries invisible Unicode characters, Claude Code removes them. The timing is worth knowing: the removal happens when you press Enter, the keystroke that submits your message. So you can paste the copied text, add your own instructions around it, and press Enter, and Claude Code strips the invisible Unicode characters at that point.